The Zoom RTMS signaling connection, the control WebSocket between a client and Zoom's Signaling Server, opens with a numbered message exchange. The client sends a Handshake Request (msg_type 1) and receives a Handshake Response (msg_type 2), which contains `media_server.server_urls`. After the handshake with the media server is complete, the client sends Client Ready (msg_type 7) on the signaling socket. The Zoom plugin's RTMS reference in anthropics/knowledge-work-plugins lays out this sequence.